**Keeping interrupted tool calls in a resumed Claude Code turn**

Tool calls that were interrupted can disappear from a turn before Claude Code continues it under `CLAUDE_CODE_RESUME_INTERRUPTED_TURN`, the variable for automatic resume after a session ends mid-turn. To retain them, labeled as cut off, use `CLAUDE_CODE_RESUME_SHOWS_CUT_OFF_CALLS=1` in Claude Code v2.1.309 or newer. Some kinds may be removed even then, among them subagent, skill, and workflow calls and calls to tools that wait on a person. How the VS Code chat panel continues after a reload is a separate topic.